**PulseAudio packages for the Zoom Meeting SDK on Linux**

PulseAudio is what the partner-built Zoom plugin's Meeting SDK Linux reference (anthropics/knowledge-work-plugins) uses for audio support with the Zoom Meeting SDK. The Ubuntu 22/23 command installs seven packages, five of them in the libasound2 and alsa families, while the CentOS 8/9 command installs two.

```bash
# Ubuntu 22/23
apt-get install -y \
    libasound2 \
    libasound2-plugins \
    alsa \
    alsa-utils \
    alsa-oss \
    pulseaudio \
    pulseaudio-utils

# CentOS 8/9
sudo yum install -y pulseaudio pulseaudio-utils
```